Stories from a children's bedtime-story app keep ending mid-sentence. The developer deliberately set a small output ceiling on each Claude Messages API request, assuming that a generous one would reserve capacity and trigger rate limit errors sooner.

That precaution is unnecessary. The Claude API's output tokens per minute (OTPM) limit is applied in real time, and it counts only the tokens that the model really generates. A request that allows a long reply but receives 600 tokens uses 600 tokens of OTPM. Raising `max_tokens` therefore carries no rate limit penalty.

The developer should set the ceiling high enough for a complete story. The parameter is `max_tokens`, spelled `maxTokens` in the Java and PHP SDKs and `MaxTokens` in the C# and Go SDKs.